**`/memory` in cloud sessions**

`/memory` was added to some cloud sessions in Claude Code on the web in version 2.1.348, released December 15, 2026. In those sessions the command showed which `CLAUDE.md` files the session had loaded. The release brought it to some cloud sessions rather than all of them, so a given session might not offer it.